**How to prepare for Claude Sonnet 4.6 leaving the model selector**

These steps follow the guidance in Anthropic's claude.com changelog entry of November 24, 2026, which announced that Claude Sonnet 4.6 would be removed from the model selector, the list from which a Claude user chooses a model. The deadline it gave was December 8, 2026.

1. **Check the plan.** The change applied to four plans: Free, Pro, Max, and Ultra. Team and Enterprise plans were outside it.

2. **Check where Claude is being used.** Chat and Claude Cowork were affected, including when used in Claude Desktop and Claude Mobile. Claude Code and the Claude API were not part of the change.

3. **Find what still runs on Sonnet 4.6.** Anthropic's warning named three kinds of items: chats, tasks, and scheduled tasks. Some of these, it said, would not switch models on their own.

4. **Pick Claude Sonnet 5.5 in each one.** Sonnet 5.5 was the model Anthropic named as the one to switch to. The instruction was per item, so the selection was to be made in each chat, task, or scheduled task concerned.

5. **Finish before December 8, 2026.** Both the general advice to move chats to Sonnet 5.5 and the specific warning about items that would not switch carried that same date.

As an example, consider a Pro subscriber with two chats and one scheduled task on Sonnet 4.6. To be covered whichever of them would not switch, that person would open all three and select Sonnet 5.5 in each before December 8.